**Q: I'm logged in to Claude in another tab, yet "Sign in with Claude" on an app's site wants me to log in again. Is that normal?**

It can happen. In Sign in with Claude, a beta feature, you may be asked to log in before the approval page appears even when you already have a Claude session. Confirm that the address is auth.claude.com, then log in with Google or your email address.

Two related messages can appear:

- "Your organization requires single sign-on (SSO)": log in through your organization's SSO.
- "Sign in again to continue": log in to Claude once more.